**Correcting a colleague's misspelled name in Claude**

Someone managing a Claude Team or Enterprise organization may notice that a colleague's name is misspelled or out of date and want to fix it. Claude offers no way to do that for another person. The colleague has to sign in and make the correction themselves, and the place to send them is Settings > General, which holds the "Full name" field.